Crosby, Commure and Translucent each use agents to speed up recurring processes, according to Anthropic's "The Claude Code guide for startups" (August 20, 2026). Crosby summarizes thousands of legal documents with subagents. Commure sweeps claims data to flag anomalies across sites. Translucent continuously mines hospital financial data for warning signs that, in the guide's words, "no analyst team could catch in time."